# Troubleshooting AI in research work: four complaints

Each entry pairs a complaint with the response taught in AI Fluency for Scientists (beta), a course on Claude Academy.

**"The answers could apply to any lab."**
Missing context is the likely cause, since the course notes that AIs tend toward generic answers when they lack context about your work. "Give AI the context and goals it needs" shows what the AI has to know and how to keep that context in place between sessions. You leave it with an AI that knows your research, your methods and your goals, plus five experiments to try.

**"I can't tell whether the output is right."**
Ask for an answer in checkable form, with the code, assumptions and sources shown. The course teaches this skill alongside two others: testing whether the result of a handed-off workflow can be trusted, and getting help analyzing sensitive data without sharing that data.

**"I am doing the same projects, only faster."**
Lesson 32, "Think more ambitiously: level up your ideas", takes 2 minutes and addresses this directly. Completing the same project sooner is just one use of the speed that AI provides. AI can also be used to make the idea itself more ambitious.

**"A new model came out and I don't know whether it helps me."**
New models appear often, and their public scores reveal little about your own work. "Set benchmarks for the progress that matters to you" has you build a benchmark of your own, a repeatable measure of the tasks you care about. With it you can tell in minutes whether a new model does better at your work. You also decide beforehand what you will do when it does.